Consider a Model Context Protocol (MCP) client that requests `https://attacker.example/.well-known/oauth-authorization-server` and receives metadata containing this value:

```
"issuer": "https://honest.example"
```

The client MUST reject the document, because the issuer it declares is not the identifier from which the well-known URL was built. Any such mismatch means the metadata MUST NOT be used. Version 2026-07-28 of the MCP specification requires this check after authorization server metadata is retrieved. It is the `issuer` validation defined in RFC 8414 Section 3.3 or OpenID Connect Discovery Section 4.3, which demands identical values.